Files belonging to one legal matter are off limits while Claude drafts a policy redraft for a different matter in Anthropic's regulatory-legal plugin. The single exception is when the `Cross-matter context` setting has the value `on`. This restriction on reading across matter folders appears in the matter-context instructions of the `/policy-redraft` skill, published in the anthropics/claude-for-legal repository on GitHub.